**Why the Claude apps gateway may refuse to start over a path prefix**

Current Claude Desktop will not run a path that opens with `\??\` or `/??/`. As of Claude Code 2.1.281, dated September 23, 2026, the Claude apps gateway rejects the same form by declining to start at all. If a gateway on that version or later won't come up, one thing to check is whether any entry under `managedMcpServers` has an `envHelper` path with either prefix.